**Q: My understanding is that a Zoom recording's MP4 already has sound, and the M4A is just the audio alone. Is that so, and what are the other file types?**

That is right, according to the Recording & Transcription guide in the partner-built Zoom plugin in Anthropic's knowledge-work-plugins repository. Zoom recording files come in multiple formats, and each entry in `recording_files` identifies its format through the `file_type` field. The guide describes four values:

- `M4A` is an audio-only recording.
- `MP4` is a video recording that includes audio.
- `TRANSCRIPT` is a JSON transcript.
- `VTT` is a WebVTT caption file.

The guide's example switches on `file.file_type` and saves these four types under the labels `audio`, `video`, `transcript` and `captions`.